**Q: Why did slow data matter so much for the IRC's health programs, and why not just standardize it?**

Kristy Crabtree, global lead of technology for programs at the International Rescue Committee (IRC), said health programs have a lot of seasonality and that windows for intervention close. In her words: "You might catch something, but it's too late to do anything about it." As for standardizing, Anthropic's case study on the IRC's Claude Enterprise pilot says that was never a realistic option. Crabtree called the scale of the problem significant and said close to 2000 healthcare facilities in sub-Saharan Africa have the same data problem. She said Claude created an opportunity to build flexible tools that help teams make better use of data already available to them.